The portfolio-rebalance-review skill, from Anthropic's Claude for Financial Advisors plugin, warns about a quiet failure in BlackRock Advisor Center. According to the skill, a holdings read on a model outside the firm's entitlement comes back empty rather than failing: no holdings, a zero weight total, and metadata that looks like any other model's. Claude is told to check that a target actually carries holdings before scoring against it, because a silent zero target produces drift figures that are all wrong in the same direction.